The `trade-study-report` skill in the Claude for Manufacturing plugin describes its sensitivity analysis, which tests how the ranking changes as criterion weights vary, as "the most valuable part of the skill and the part most often skipped." Its reasoning is that weights are subjective: somebody decided, for example, that cost was 30% and weight was 25%. A recommendation without a sensitivity check hides how much that decision mattered.